The cold-start-interview skill in Anthropic's commercial-legal plugin (anthropics/claude-for-legal) chooses its action from the state of `~/.claude/plugins/config/claude-for-legal/commercial-legal/CLAUDE.md`. If the file does not exist, Claude is to start the interview. If it contains `<!-- SETUP PAUSED AT: -->`, Claude greets the user and offers to resume from that section. With `[PLACEHOLDER]` or `[Your Company Name]` markers but no pause comment, Claude offers to start fresh or resume where the placeholders begin. A populated file means the interview is skipped unless `--redo` or `--side <sales|purchasing>` is passed.